**I follow a handful of prediction market wallets in Polywhaler. Will Claude see that list, and could it start adding or dropping wallets?**

With the Polywhaler plugin connected, you can ask Claude about your watchlist, which shows the wallets you follow and where they agree. Changing the list needs your permission: Claude can follow and unfollow wallets for you only if you allow it when you connect the plugin.

The watchlist is the one exception to the plugin's read-only design. Apart from it, every Polywhaler tool is read only. Following a wallet is not trading, and none of the plugin's tools can place orders, move money or access a trading account.